**Q: I assume Claude Code doesn't check its work at all unless I set something up. True?**

No. Verification is how agents check their work before responding, and Delba de Oliveira's July 22, 2026 article "Building verification loops in Claude Code with skills" says Claude already does some of it. It does so by observing deterministic signals in your codebase, including type checkers, linters, tests and runtime errors. The gap is whatever Claude can't infer from those signals: that remainder becomes the steps you take by hand to check a feature. Those manual steps can be turned into verification loops, iterative processes in which Claude checks the work and attempts to fix it.